Interpretive content should look different from data tables and prose, so bullets under Earnings Highlights, Strategic Fit, Integration Considerations and Conversation Starters are indented 360 DXA (a quarter inch) and hang from the bullet character. Purely informational bullets within relationship sections sit at 180 DXA without hanging. Both kinds share the • character, with no -, ▸ or numbered lists on any tear sheet. These rules belong to the tear-sheet skill of the S&P Global plugin in Anthropic's anthropics/financial-services repository.